Priya runs internal tooling at a logistics company on Claude Enterprise. Her team keeps a spreadsheet of every update shipped for a shared code-review Plugin, and the spreadsheet has drifted from what was really published. She wants the history straight from Anthropic.

The List Plugin Versions endpoint of Anthropic's Plugins API gives her that. It is `GET /v1/organizations/plugins/{plugin_id}/versions`, and it returns the versions of one Plugin, newest first. Priya puts the Plugin's ID, which is prefixed `plugin_`, into the path and reads the `data` array from the top to see the most recent releases before the older ones.

The Plugins API is available only to Claude Enterprise organizations. It is not offered to Claude Platform (Claude Console) organizations or to organizations with HIPAA readiness enabled.